Profiles created in one organization and Claude requests sent from a cloud platform have to be connected before attribution begins. Which account gets connected varies by platform: a Google Cloud project for Vertex AI, an AWS account for Amazon Bedrock, and for Microsoft Foundry the organization holding the Foundry resource (deployments hosted on Anthropic only). In every case the other end is the organization that created the user profiles, the records of your end customers. This linking step comes before any user profile ID is sent.